**Ruling out suspects after thinking is rejected**

While debugging a 400 error from Claude Opus 5.6 that says a block `is bound to a different conversation`, you diff two requests and see several differences. You can cross off any that involve `model`, `effort`, `max_tokens`, `tool_choice`, `metadata`, or `thinking.display`, since none of them is compared. Look at `system`, `tools`, and the earlier messages, and confirm that no thinking block between others was left out or moved. Those are the causes of a failed prefix check, the Claude API test run for models with preserved thinking.